**Do I need to generate a label for each async call, or extract one, so late results get matched up?**

No. With async tools on the Claude API, you link a late result to its call by putting the call's `id` in the `tool_use_id` of a new `tool_result` block.

The API does add short text of its own to running results and late results, and possibly a short paragraph to the system prompt when the wait tool is declared. Your application neither writes nor parses any of it. That added text gives each async call a short reference, which is meant for Claude alone. It isn't the call's `id`, you never send it, and your tool loop needs no code to read it.